Project tag filters in the Usage and Cost Analytics API (beta, `analytics-usage-cost-2026-08-24`) join values of one key with OR and join different keys with AND. This filter selects usage whose `cost_code` is `CC-4410` or `CC-5120` and whose `team` is `search`:

```
tags[claude_project][cost_code][]=CC-4410
tags[claude_project][cost_code][]=CC-5120
tags[claude_project][team][]=search
```

It uses three tag values. A request may use up to 20 in total, and exceeding that returns a `400` error.